**Q: Honestly, I have no idea how to write good test prompts or graders for my Claude Code plugin. Do I have to write them all by hand?**

No, Claude can draft the suite with you. From the plugin's root directory, run:

```bash
claude plugin eval init
```

An interactive Claude Code session opens. Claude reads the plugin, asks what a good result looks like, and suggests prompts that should trigger it along with ones that shouldn't. It designs graders (pass/fail checks) for each, trials them once, and writes a case directory per prompt under `evals/`, named after that prompt. Leave with `/exit` or Ctrl+D when Claude says the suite is ready. If a session is already open at the plugin root, ask Claude there to run the command, and it poses the same questions in that conversation.